Kenji, who builds internal software for a chain of garden centres, has written a function that computes a result as an object. He is unsure whether his tool should hand that result back as text, as the object itself, or both. His server depends on v1 of `@modelcontextprotocol/sdk`.

The tool registration pattern in the Node/TypeScript guide of Anthropic's mcp-builder skill returns both. The handler passed to `server.registerTool` looks like this:

```typescript
async ({ param }) => {
  const output = { result: `Processed: ${param}` };
  return {
    content: [{ type: "text", text: JSON.stringify(output) }],
    structuredContent: output // Modern pattern for structured data
  };
}
```

The `content` array carries one text item, the output turned into a JSON string with `JSON.stringify`. The `structuredContent` field carries the same `output` object directly, and the guide's comment calls it the modern pattern for structured data. New servers should use the v2 guide rather than this v1 one.